**What sets an agent's behavior for a whole conversation in the Claude Agent SDK**

How Claude behaves, what it can do and how it styles its responses are shaped from the start of a conversation by an initial set of instructions. In the Claude Agent SDK those instructions can come from three places: a minimal default that the SDK falls back on, the Claude Code CLI's own prompt selected through the `claude_code` preset, or a custom string written by the developer. That instruction set is the system prompt, configured through `system_prompt` in Python or `systemPrompt` in TypeScript.